Pre-warming, also called re-warming, is one of two options in Claude prompt caching when requests that share a prefix start more than an hour apart. At that spacing both TTL (time-to-live) settings, 5-minute and 1-hour, run out before the next request arrives, so neither helps directly. A developer can re-warm the cache on a schedule or accept the cold miss, meaning a request that finds no cached entry to read.